**Briefing: people, repairs and earlier fixes in a root-cause investigation**

Anthropic's Claude for Manufacturing plugin, kept in the anthropics/claude-plugins-official repository, includes a skill named root-cause-capa. The skill's reference file `pattern-checks.md` lays out four checks: SPC (statistical process control) drift on the relevant characteristic, clustering of failures, correlation with a maintenance event, and recurrence. Three of them touch work that people did, and each carries a specific instruction.

*Operators.* When failures cluster by operator, the finding should describe the pattern and leave the person's competence out of it. The skill contrasts a symptom, "The operator misread the print", with a root cause, "Two revisions of the print were in circulation and the shop copy was not controlled", and calls the second the same evidence read properly. It holds that an investigation finishing on a named individual has almost always stopped one question early.

*Maintenance.* A service, adjustment or repair shortly before the failures began is a change, and any change is a candidate cause. One reason is that the repair may have been done wrong. Aligned timestamps are a precondition, so the check is gated on `time-alignment.md` verifying; if alignment fails, the check is not run and the output reports that.

*Earlier corrective actions.* The skill ranks `recurrence_prior_capa_failed` as the highest-signal recurrence input, where CAPA means corrective and preventive action. A previous investigation reached a conclusion, somebody implemented a fix, and the problem came back anyway. Two explanations remain: the earlier root cause was wrong, or the corrective action never really happened. The skill says both are worth stating, and that the earlier 8D problem-solving report is worth reading before proposing another.